The company being previewed is set apart from its competitors by an `isSubject: true` flag in two charts of the report template for the S&P Global plugin's earnings-preview-beta skill. In the valuation ranking it gets a navy bar among light blue ones, laid out horizontally with `indexAxis: 'y'` from highest to lowest last-twelve-months price-to-earnings ratio (LTM P/E). That chart comes from `createPEChart`:

```js
companies.sort((a, b) => b.pe - a.pe);
```

In the performance chart, every series is divided by its first price and indexed to 100. The subject's line is solid at width 3 and the others are dashed at 1.5, as drawn by `createCompPerfChart`.